**Q: I heard the old computer use tool is gone everywhere with Claude Fable 5.2. We're on Amazon Bedrock. Do we have to rewrite now?**

Amazon Bedrock is the exception. There, both Claude Fable 5.2 and Claude Mythos 5.2 still accept the earlier `computer_20251124` computer use tool. When you call them through the InvokeModel API, put `computer-use-2025-11-24` in the `anthropic_beta` array of the request body. This fragment shows the field:

```json
{
  "anthropic_beta": ["computer-use-2025-11-24"]
}
```

The exception doesn't carry over to other platforms. Anywhere other than Amazon Bedrock, declaring `computer_20251124` for either model returns a 400 `invalid_request_error`, and computer use goes through the `computer_toolset_20260801` toolset instead.